An error spike in a connected monitoring tool, a failing test with the function behind it in the code, and root-cause reasoning worked out in a coding session can all sit together on one incident page. Anthropic used this example on June 18, 2026 to show how different parts of a session's context are merged in an artifact, the shareable web page that Claude Code builds.